**Owner approval of eval inputs in `/claude-api build-eval`**

Owner approval is the explicit yes that the person responsible for a Claude-powered app gives after looking at the eval's inputs, the example cases the app will be run on. It works as a gate: in the `/claude-api build-eval` workflow, nothing advances until the owner has seen the cases and agreed to them. The gate exists because this yes is the thing that makes the owner trust the final number. Leave it out, and the result is an eval that is technically runnable and practically ignored.